**Shipping a PDF, ZIP, icon, or executable in a plugin**

Putting a `.pdf` manual, a `.zip` archive, an `.ico` icon, or a compiled executable in a plugin folder means the Claude plugin directory holds that plugin for a reviewer. To avoid the hold, limit the folder to three kinds of content: text, which includes SVG; font files; and complete images in PNG, JPEG, GIF, or WebP format. The developer portal reports other binary files as **Files or downloads the validator couldn’t inspect**.